# Troubleshooting: `401 Authentication failed` when an Azure managed identity calls the Claude API

**Symptom.** A workload on an Azure VM, App Service or similar resource uses Workload Identity Federation (WIF), in which a Microsoft Entra token is traded at `POST /v1/oauth/token` for a short-lived Anthropic access token. The exchange comes back as a `401` `authentication_error` whose message is only `Authentication failed`.

**What a working exchange looks like.** The status is `200`, and the body has an `access_token` that begins with `sk-ant-oat01-` plus an `expires_in` value counted in seconds.

**First step.** The error is opaque, so read the deny reason on the authentication history page of the Claude Console, at `platform.claude.com/keys/workload-identity?tab=history`. Then decode the Entra token and compare its claims with your Anthropic configuration: the federation issuer (the record for your Entra tenant) and the federation rule (the claims a token must match).

**The four most common Azure-side causes.**

1. *Issuer.* The issuer's `issuer_url` has to be identical to the token's `iss`. For v2.0 tokens, that is `https://login.microsoftonline.com/<TENANT_ID>/v2.0`. The `ver` claim tells you whether you received a `1.0` or a `2.0` token.
2. *Lifetime.* A managed identity token can span 24 hours from `iat` to `exp`. An issuer left at the 1-hour default, or at the `7500` that the **Connect workload** wizard sets, rejects it. Set `max_jwt_lifetime_seconds` to `86400`.
3. *Audience.* The rule's `audience` has to equal `aud` exactly. With v2.0 tokens, the value is the client ID of the app registration that stands for the Claude API audience.
4. *Claim name.* If the rule matches on a claim that is missing from the token, it can never pass. A v1.0 token puts the client ID in `appid`, so a match on `azp` fails.